**Worked example: two prompts for Unify in Claude**

The Claude marketplace listing for the Unify plugin suggests two prompts to try. Read side by side, they illustrate the two things the plugin is described as doing: running outbound, meaning outreach to prospects, and reporting on it.

**Prompt one: building the outreach**

> "Find champions from my customer accounts who recently started new roles, get their verified emails and mobile numbers, and draft a sequence"

Its three clauses line up with stages of the end-to-end workflow in the listing. Finding champions who recently started new roles corresponds to building a target list. Getting verified emails and mobile numbers is enrichment, which the listing describes as adding verified emails and phone numbers to contacts. The last clause matches drafting personalized sequences. One stage goes unmentioned in this prompt: syncing it all back to the user's CRM.

Among the plugin's tools, four have names that refer to sequences: `create_sequence_enrollment`, `get_sequence_enrollment`, `delete_sequence_enrollment` and `delete_sequence`.

**Prompt two: checking on results**

> "Show me the breakdown of tasks completed by reps over the last 30 days."

This request concerns rep activity, one of three subjects the listing names for asking what is working. Reply rates by sequence and conversion are the other two. The prompt specifies what to count (completed tasks), whose tasks they are (the reps'), and a period (the last 30 days).

Tasks also appear in the plugin's tool list, as `create_task`, `complete_task` and `delete_task`. The listing does not state which tools either prompt would call.